Carlos has finished the event-driven automation in his Claude Code plugin and wants to check it before sharing it with other developers at his agency. In the development workflow of Anthropic's plugin-dev toolkit, the last stage is Test & Validate, and it uses three utilities from the hook-development skill: `validate-hook-schema.sh`, `test-hook.sh` and `hook-linter.sh`. The first validates the structure of `hooks.json`, the second tests hooks before deployment, and the third lints hook scripts for best practices. The toolkit's README shows them run like this:

```bash
./validate-hook-schema.sh hooks/hooks.json
./test-hook.sh my-hook.sh test-input.json
./hook-linter.sh my-hook.sh
```

Carlos substitutes his own hook script and test input file.